Marcus teaches sixth grade, and while asking Claude for tiered versions of a ratio lesson he mentions the lesson's cool-down and a "Stronger and Clearer Each Time" routine. He never names his curriculum, yet he wants the plan to sound like the materials he uses every day.

The math reference of the `k12-lesson-differentiation` skill, in Anthropic's k12-teacher-skills repository, tells Claude to check for Illustrative Mathematics (IM) before anything else. Signals can appear anywhere in the conversation: the names "IM", "Illustrative Mathematics" or "IM 360"; IM terminology such as MLRs, cool-down, "Stronger and Clearer Each Time", a launch-explore-discuss structure, or IM unit or lesson references; or an uploaded IM teacher guide. Marcus's wording contains two of those signals. If IM use is confirmed, the lesson is treated as IM-confirmed throughout, and the teacher plan uses IM discourse language and structures.